Anthropic's Societal Impacts team studied how developers actually work with AI, and its research is cited in Anthropic's 2026 Agentic Coding Trends Report. The team found that developers used AI in roughly 60% of their work. The same developers reported being able to "fully delegate" only 0-20% of tasks, a figure the report uses to argue that the work is collaborative.